**Q: We'd like our leads team to be able to close Code Review's findings under Claude Approvals, but a lead shouldn't get to close them on a pull request they wrote. How do I write that?**

Use the `findings` key in the policy file, on a rule with no `if`, beside `verdict`:

```yaml
# in .claude/approvals.yml, on a rule with no if, beside verdict
    findings:
      resolution:
        claude/code_review: [acme/leads, "!pr/authors"]
```

Findings are the review threads that a classifier reports. This list lets the `acme/leads` team close the ones from Code Review (`claude/code_review`), while the quoted `"!pr/authors"` item excludes the pull request's authors. Keep such lists short, because listed users can pass a failed review by closing findings with nothing fixed.